A graduate student who has never reported a security bug sits in front of an empty form. She has found a problem in Claude for Financial Advisors, Anthropic's plugin of advisor workflows for Claude Cowork, and is unsure how much to write or whether she must solve the problem herself first.

The security policy in the anthropics/claude-for-financial-advisors repository names four things a vulnerability report should contain. The first is a description of the issue. Next come the steps to reproduce it, followed by its potential impact. The last item is a suggested fix, which the policy requests only "if you have one." She can therefore submit without a remedy, covering what the issue is, how to trigger it again and what harm it could do. The report goes through Anthropic's HackerOne submission form, not a public GitHub issue.